Before a quarterly review, the head of a game studio's art department wants to know how one particular project is currently labeled. She has no changes in mind and simply needs to see what is attached to it today.

Her technical lead can answer with the Get Project Tags endpoint, a beta endpoint of the Claude API documented on the Apps page of the organization reference. Tags pair a tag key with a value, and this call retrieves the tags of a single project, identified in the path by `claude_project_id`:

```
GET /v1/organizations/apps/projects/{claude_project_id}/tags
```

The method matters here. A GET on this path reads the project's tags, while a POST to the same path is the separate Update Project Tags endpoint, which sets or removes them. For the review, the lead needs only the GET.